**Avoiding unintended cloud billing after a runner update**

If you don't want Claude Code sessions on your self-hosted runners billed to your own cloud account, inspect the runner image before installing v2.1.345 or later. Open the image's managed settings file and remove any Amazon Bedrock or Google Cloud settings it contains. Operators who do want sessions charged to that cloud account can leave the settings in place. Self-hosted environments are a public beta feature of Team and Enterprise plans.